One client of a code-review platform is a security consultancy. It reaches Claude only through the platform, and it asks to take part in a program that Anthropic runs. The platform's developer considers collecting the consultancy's answers in a shared document and forwarding them by email.

Claude Platform has a set path for this, within its guidance on user profiles, the feature that lets Anthropic tell each end customer's Claude API traffic apart. The consultancy is an end customer, since it uses Claude through someone else's platform. When an end customer wants to use an Anthropic program through your platform, you send that customer a link to the Verification Portal. The Cyber Verification Program is one example of such a program. The developer skips the shared document and sends the consultancy the Verification Portal link.